Brave (AppleScript), an extension that lets Claude control Brave Browser, has tools for tabs and tools for navigation. The tab-related ones are `get_current_tab`, `list_tabs`, `close_tab`, `switch_to_tab` and `reload_tab`. Its navigation tools include `open_url`, `go_back` and `go_forward`. These eight are part of the ten tools that the extension provides.